The team style guide at a bike-share operator says: catch "not found" first, then "too many requests", then everything else. That rule came from their Ruby services, where the Claude API SDK has one exception class per status. A new station-report generator is written in Go, and its author cannot follow the rule as written.

The Claude API Go SDK has no chain of per-status exception classes. A 404, a 429 and every other non-2xx response come back as the same type, `*anthropic.Error`. What separates them is the `StatusCode` field:

```go
var apierr *anthropic.Error
if errors.As(err, &apierr) {
    switch apierr.StatusCode {
    case 404:
        // bad model ID / resource
    case 429:
        // back off and retry
    default:
        // other API error
    }
}
```

In Go the `case` labels do the work that separate `rescue` clauses do in Ruby. A spend-cap 429 is not retryable.